One per user is Anthropic's recommended starting point for the durable list of events that triggers an always-on agent, with further splitting available when more parallelism is required. A relational database suits the list well, each event being added as a new row. Every event's status should be tracked, and duplicates can be dropped by comparing the unique identifiers that come from whatever sent the event. This advice in "Building always-on agents" concerns the primitive named the event inbox.